# The funding-digest Skill in the S&P Global Plugin

Anthropic's GitHub repository anthropics/financial-services includes a partner-built S&P Global plugin, and one of its skills is funding-digest, titled "Weekly Deal Flow Digest." The skill is an instruction file at `plugins/partner-built/spglobal/skills/funding-digest/SKILL.md`. It produces a single-slide PowerPoint (PPTX) that summarizes key takeaways from recent funding rounds and notable capital markets activity across the sectors or companies a user watches. The data comes from S&P Global Capital IQ.

## What the slide holds

The slide carries key takeaways, valuation data and Capital IQ deal links. Every deal links back to its Capital IQ profile so that a reader can drill down quickly.

## When the skill applies

The skill is meant for requests for a deal flow summary, weekly recap, funding digest, transaction roundup or capital markets briefing. Its listed trigger phrases include "deal flow digest", "weekly funding recap", "deal roundup", "what happened in [sector] this week" and "capital markets update". Any periodic briefing request about deals, raises or rounds also qualifies.

## What it depends on

Two dependencies shape the work. The first is a nested skill for building slides: Claude is told to read `/mnt/skills/public/pptx/SKILL.md` before generating the PowerPoint, together with its sub-reference `pptxgenjs.md` for creating a slide from scratch.

The second is S&P Global's identifier system, which resolves company names to legal entities. According to the skill, this works well for most companies but has known failure modes that cause empty results. The skill therefore defines entity-resolution rules and asks that they be applied throughout the workflow to avoid silent data loss.